**An MCP App hidden by an organization's tool or connector setting**

A member of a Team or Enterprise organization can connect a connector, keep it turned on, and still find no MCP App on the Artifacts page in Claude. On those plans the organization must also allow the app. Claude withholds the listing if the organization has set either the connector or the global entry point tool to **Blocked**. A global entry point is the mark on a tool that makes its app available from that page.